# Hardcoded Results Versus Live Formulas in the xlsx Skill

A number can reach a spreadsheet cell in two ways: Python computes it and writes the result, or the cell holds an Excel formula. The `xlsx` skill in the Excel demo of Anthropic's `claude-agent-sdk-demos` repository tells Claude always to use formulas, and it marks that instruction as critical.

This is code that the skill labels wrong, because each cell receives a fixed value:

```python
total = df['Sales'].sum()
sheet['B10'] = total  # Hardcodes 5000

growth = (df.iloc[-1]['Revenue'] - df.iloc[0]['Revenue']) / df.iloc[0]['Revenue']
sheet['C5'] = growth  # Hardcodes 0.15

avg = sum(values) / len(values)
sheet['D20'] = avg  # Hardcodes 42.5
```

The version labeled correct fills the same three cells with formula strings for a total, a growth rate and an average:

```python
sheet['B10'] = '=SUM(B2:B9)'
sheet['C5'] = '=(C4-C2)/C2'
sheet['D20'] = '=AVERAGE(D2:D19)'
```

With formulas, the spreadsheet stays dynamic and can recalculate when its data changes. The rule extends to every calculation, whether a total, a percentage, a ratio or a difference.

For financial models, the skill draws a similar contrast inside the formula itself. Writing `=B5*1.05` embeds the growth rate as a hardcoded value, whereas `=B5*(1+$B$6)` reads it from a cell. Claude is told to put all assumptions, such as growth rates, margins and multiples, in separate assumption cells and to refer to those cells.

Recalculating formula values is the job of the skill's `recalc.py` script, which requires LibreOffice. Claude may assume that LibreOffice is installed, and the script configures it automatically the first time it runs.